**`name` and `description` in SKILL.md frontmatter**

The `name` and `description` fields sit in the YAML frontmatter of a skill's SKILL.md file. According to the skill-creator skill in Anthropic's financial-services repository, they are the only fields Claude reads to determine when the skill gets used, so it is very important that they state clearly and comprehensively what the skill is and when it should be used. The guide's own frontmatter covers both points:

```yaml
name: skill-creator
description: Guide for creating effective skills. This skill should be used when users want to create a new skill (or update an existing skill) that extends Claude's capabilities with specialized knowledge, workflows, or tool integrations.
```